**Worked example: fixing code delivered as an archive in Claude Managed Agents**

A developer has a small project packed as `project.tar.gz`. It contains TypeScript source (`.ts`), a `.json` data file and a `.md` document, and the developer wants an agent to correct a bug and return the fixed file. The setup uses the Claude Managed Agents beta on the Claude API with the Python SDK, and `client`, `agent` and `environment` are already defined.

The archive is uploaded through the Files API and mounted, meaning that a copy is placed in the session's sandbox:

```python
from pathlib import Path

archive = client.files.upload(file=Path("project.tar.gz"))

session = client.beta.sessions.create(
    agent=agent.id,
    environment_id=environment.id,
    resources=[
        {
            "type": "file",
            "file_id": archive.id,
            "mount_path": "/bundles/project.tar.gz",
        },
    ],
)
```

Nobody created a `bundles` folder beforehand, and nobody had to, because parent directories are made automatically. The archive is now at `/mnt/session/uploads/bundles/project.tar.gz`.

Unpacking can happen inside the session. The agent can extract `.tar.gz` archives, and `.zip` archives too, using bash. The contents are all formats it can handle: source code such as `.ts`, `.js`, `.py`, `.go` and `.rs`, data such as `.json`, `.csv`, `.xml` and `.yaml`, and documents such as `.md` and `.txt`.

Since the mounted archive is a read-only copy, the repair doesn't overwrite it. The agent writes modified versions to new paths in the sandbox. The developer asks for the final file to be saved in `/mnt/session/outputs/`, because anything written there is exposed through the Files API under the session's scope. From that point the developer lists the session's files with `client.beta.files.list()`, filtering by `scope_id` with the `managed-agents-2026-04-01` beta header, and retrieves the fix with `client.files.download()`.